Ravi, a QA engineer, pastes the same instruction into Claude Code several times a week and wants a short name for it, something like the `/clear` he already types.

That is a command: a reusable instruction invoked by typing `/name` in the prompt. Claude Code has built-in ones, such as `/clear`, `/model`, and `/compact`, that control the session. Ravi has two ways to add more. He can define his own as files in `.claude/commands/`, or he can install commands from a plugin.

He also has a longer release routine with many steps that he'd like to package. For that one a skill is the better choice, since skills are the recommended way to package multi-step commands in Claude Code.